Prompt caching on the Claude API stores a request's prefix so that later requests can read it at a reduced rate, and it comes with two lifetimes. The 5-minute duration is the default, and writing to it costs 1.25x the model's input price. The 1-hour duration is the alternative, and writing to it costs 2x the input price. Neither lifetime softens a cache miss: when a request fails to find its prefix in the cache, the entire prefix is charged at the write price of the duration in use rather than at the read price.